Before writing a retry loop around Claude API calls in Python, check what the Anthropic SDK already does. A dropped connection is tried again automatically, and so is a response with status 408, 409, 429, or 500 and higher. The SDK spaces its attempts with exponential backoff and, unless configured otherwise, stops after 2 retries. That built-in count is the default of the setting named `max_retries`.